**Troubleshooting the load step of a Docker Compose restore (self-hosted Claude Managed Agents)**

The following command creates a second database in the `postgres` container and loads the decrypted backup into it:

```bash
docker compose exec -T postgres sh -c 'psql -U "$POSTGRES_USER" -d postgres \
    -c "DROP DATABASE IF EXISTS ${POSTGRES_DB}_restored" -c "CREATE DATABASE ${POSTGRES_DB}_restored"' \
  && age -d -i cma-backup.agekey cma_server-<old-version>.dump.age \
  | docker compose exec -T postgres sh -c 'pg_restore -U "$POSTGRES_USER" -d "${POSTGRES_DB}_restored" --no-owner --exit-on-error'
```

**You can't tell whether it worked.** Success looks like `DROP DATABASE` and `CREATE DATABASE` in the output, with no error following them.

**An error appeared after those lines.** Fix whatever caused it and run the whole command again. It begins by dropping any leftover `_restored` database. Your current database is safe, because the load goes into a separate one precisely so that a failure can't harm it.

**You replaced `$POSTGRES_USER` or `$POSTGRES_DB` with your own values.** Put them back as written. The container sets both variables.

**Clients are still sending requests.** Clients, and any workers that you started yourself, should be stopped before the load.

**Roles can reach the new database that can't reach the current one.** A new database accepts connections from any PostgreSQL role, which can then read its live session text. If the current database restricts `CONNECT` or has default privileges, apply the same settings immediately after the second database is created.

**Your shell exports Anthropic credentials.** Compose hands the values of three variables to your server, and the server uses them for model calls. Clear them before any Compose command, and stay in that terminal for every `docker compose` command in the restore:

```bash
unset ANTHROPIC_BASE_URL ANTHROPIC_API_KEY ANTHROPIC_AUTH_TOKEN
```